Generating a slide deck, a spreadsheet, a Word file or a PDF is the job of Agent Skills, one of the capabilities a Bedrock customer picks up by moving to Claude Platform on AWS. Running code inside Anthropic's managed sandbox is covered by code execution, also gained in that move. For checking quotas and analyzing usage, the migrated team uses the Claude Console. Leaving Amazon Bedrock for this Anthropic-operated platform additionally gives the team direct Anthropic support.